A farm co-operative's agent crunches harvest spreadsheets with shell commands inside a sandbox that has almost no network access. A member asks for it to read crop reports from a public file-sharing site, and the developer is about to approve that site, assuming only page reading gains access.

In Claude Managed Agents, an environment with `limited` networking uses `allowed_hosts` for the `web_search` and `web_fetch` tools as well: a host must match the list for `web_fetch` to read it or for `web_search` to show its results. The same list serves the sandbox, so a host added for the sake of the web tools is also open to the sandbox where `bash` runs.

Before adding the file-sharing host, the developer decides whether the agent's shell commands should be able to reach it, because listing it grants both kinds of access.